**Q: What does it look like in Claude Code when the slash menu can't find anything for what I typed?**

Claude Code displays a message of this form in the `/` command menu:

```
No commands match "/name"
```

It appears when your text matches nothing in the menu. One cause is that the command you're after isn't available to you, because Claude Code leaves most such commands out of the list. Another is that you typed only part of a hidden command's name, such as part of `/heapdump`, and nothing visible matched it.

This message is separate from "Unknown command". The no-match text shows while you're filtering the menu, whereas "Unknown command" is reported after you submit the text.